**Q: Ran the Claude Security plugin in Claude Code on our large repo with default settings and the report was thinner than I expected. That means one pass caught everything there is, right?**

Don't assume so. The default scan effort, the setting for how deep a scan goes, is `medium`, and one `medium` scan may not report everything that further scanning would. When a scan of a large repository finds less than you expect, you have three options: choose `high` scan effort, scan a second time, or do both. Each can report findings that a single `medium` scan doesn't.

You request the higher level at the Claude Code prompt:

```text
/claude-security scan my public API code at high
```

A repeat run is useful because scans are nondeterministic, so two scans of the same code can surface different findings.